A developer who looks for the text of prompts and responses from an application calling the Claude API with an API key will not find it in the Compliance API. The same holds for Claude Console workloads. Only flagged messages, returned by the Safety Cases API, fall outside that rule. What these workloads do expose is administrative and resource events, meaning who did what and when. Those events arrive through the Activity Feed, which by design leaves out what was said in any prompt or response.